The number of web searches performed is one of the metrics that Claude Enterprise organizations receive from List User Activity, called as `GET /v1/organizations/analytics/users` with a `read:analytics` key. There is no need to open a product object like `science_metrics` or `office_metrics` to find it, because each entry in the `data` array carries it directly as `web_search_count`, typed as a number.